**Q: I'm new to the earnings-reviewer plugin in Anthropic's financial-services GitHub repository. How is its report supposed to show whether a quarter changed the investment case?**

The report-structure template in the plugin's earnings-analysis skill gives pages 6-7 of the DOCX earnings update report to the Updated Investment Thesis. The main part is a Thesis Impact Assessment of 1-2 pages, which takes each key thesis pillar in turn. A pillar is restated as a ■ bullet and given one of three statuses:

```
■ **Thesis Pillar 1: [Original thesis statement]**

Status: [STRENGTHENED / UNCHANGED / WEAKENED]
```

After the status, the template says whether the quarter's results supported or challenged the pillar, names the specific evidence from the results, and calls for a detailed analysis of 150-200 words on how the results affect that element of the thesis.